**Q: What kind of Linux machine do I need to build against the Zoom Meeting SDK?**

The partner-built Zoom plugin for Claude, in Anthropic's anthropics/knowledge-work-plugins repository, includes a Meeting SDK Linux reference that lists three kinds of requirement. The operating system should be Ubuntu 22+, CentOS 8/9 or Oracle Linux 8. The architecture is x86_64, and no other architecture is listed. For build tools, you need cmake 3.16 or later and gcc/g++ with C++11 support. Its sample CMakeLists.txt matches those tools: it opens with `cmake_minimum_required(VERSION 3.16)` and compiles with `-std=c++11`.